To keep your own record of a Specialist from the standalone Claude Science app, copy its **Instructions** and write down its description, skills, and connectors; each Specialist is listed under **Settings > Specialists**. Custom skills are saved one by one under **Settings > Skills**, using the **Download skill** item in a selected skill's menu. That item won't work for a skill labeled **Draft**. For those, look in the **skills** folder within your **orgs** folder and copy the skill's folder. Both Settings routes depend on still having access to the app.